**Getting Claude to respond to an automated post**

When a bot or integration posts in a channel and Claude stays silent, the cause is that Claude Tag treats messages from other apps and bots as context rather than as something to answer. The fix is on the app's side: its message has to contain `@Claude`. That mention is needed for a reply, but it is not always enough, since Claude Tag leaves an app's mention unanswered in some cases.